**Five variables in, two keys out**

A Python launcher for per-session Claude Managed Agents (beta, self-hosted) sandboxes works from an allowlist of five variable names, which excludes both your API key and the environment key:

```python
SANDBOX_ENV = (
    "ANTHROPIC_ENVIRONMENT_ID",
    "ANTHROPIC_WORK_ID",
    "ANTHROPIC_SESSION_ID",
    "ANTHROPIC_WORK_SECRET",
    "ANTHROPIC_BASE_URL",  # forwarded only when set on this host
)
forward = [arg for name in SANDBOX_ENV for arg in ("-e", name)]
```

The session ID is `work.data.id`, the work ID is `work.id`, and the secret is `work.secret or ""`. Here `work` is the `BetaSelfHostedWork` item (from `anthropic.types.beta.environments`) that the SDK poller claimed.